**New to this plugin. If an account suddenly heats up, or my buyer there leaves, what does the watchlist suggest I do next?**

The watchlist skill in the partner-built Common Room plugin (anthropics/knowledge-work-plugins) pairs each situation with its own follow-up. For a spike in intent or engagement, the next step is either to research the account with the account-research skill or to draft outreach to the person engaging with the compose-outreach skill. For a buyer or champion who left, the next step has two parts: a note on the account, and a check of the buying committee, which is handled through account-research. The note is written only after you approve it.